A declined summarization request and one that yields no text call for identical handling in Claude's on-demand compaction (beta header `compact-2026-09-04`): proceed with the conversation as it is, without a summary. The response's `stop_reason` distinguishes them. A call that produced no text ends in `"end_turn"`. A call that was declined ends in `"refusal"`, and for that value the policy category behind the decision is given in `stop_details`.